**Q: My understanding is that the Vybit Notifications plugin for Claude does more than set up endpoints and fire off alerts. Right?**

Yes. Creating and triggering vybits, which is Vybit's term for notification endpoints, covers only part of what the plugin's Claude marketplace listing describes. It names four further capabilities. Claude can browse public vybits and subscribe to them. It can manage access permissions. It can view notification logs. And it can monitor API usage. Together with creating and managing vybits and triggering push notifications with custom sounds, these make up the listing's description of how the plugin integrates Claude with the Vybit notification platform.